A file such as `/tmp/gha-jwt` ends up holding the JSON Web Token (JWT) that a GitHub Actions job uses for Workload Identity Federation with the Claude API. Reading the shell command backward shows how it gets there:

```bash
curl -sS -H "Authorization: Bearer $ACTIONS_ID_TOKEN_REQUEST_TOKEN" \
  "$ACTIONS_ID_TOKEN_REQUEST_URL&audience=https://api.anthropic.com" \
  | jq -r .value > /tmp/gha-jwt
```

`jq -r .value` pulls the JWT out of the `value` field of the response. That response comes from a request, in a job granted `id-token: write`, built on two variables that the runner provides: `ACTIONS_ID_TOKEN_REQUEST_URL` for the URL and `ACTIONS_ID_TOKEN_REQUEST_TOKEN` for the bearer credential.